The `matter-update` skill of the claude-for-legal litigation-legal plugin tells non-lawyer users that their professional regulator's referral service is the fastest starting point for finding a licensed legal professional. It names the state bar in the US, the SRA or Bar Standards Board in England and Wales, and the Law Society in Scotland, Northern Ireland, Ireland, Canada and Australia, or else the equivalent body in the user's jurisdiction.